**Self-test: true or false on the SDK computer toolset**

Each statement concerns the computer toolset class, which is in beta in the Claude Python and TypeScript SDKs. A driver is the developer's class that operates the desktop, and `confirm` is the approval callable passed to its constructor.

**1. `zoom` needs a result type of its own.**
False. It shares `BetaScreenshotResult` with `screenshot`, and either result reaches Claude as a single image block.

**2. The cursor location arrives as text.**
True. `cursor_position` returns a `BetaComputerCursorPositionResult`, and Claude reads it in the form `X={x},Y={y}`.

**3. A driver with `hold_key` but without `type` can skip `confirm`.**
False. Any one of `type`, `key`, and `hold_key` triggers the requirement, and the constructor raises a configuration error when `confirm` is missing.

**4. A driver that implements `type` can sometimes be built without `confirm`.**
True. That is possible when `configs` turns off the keyboard tools that it implements. The calls that remain, clicks included, then run with no approval.

**5. Window titles and clipboard text are safe to reuse because they aren't page content.**
False. They count as untrusted along with everything else on the screen, and must not be run or passed on unchecked. Screen content steers what Claude does next, so even a notification can try to redirect typing to the wrong window or trigger an action with real effects.

**6. Passing `confirm` completes the safety work.**
False. It satisfies the one step of five that the SDK applies, which is gating actions that have real effects. Isolating the desktop, keeping terminals and launchers off it, refusing bad input, and treating the screen as untrusted fall to the driver and the deployment. The computer use tool's security considerations also still apply.